The roadmap for a job-board site says "be on Claude API version `2026-10-21` by next sprint." Its PHP service has Claude tidy up employers' listings, and the lock file shows an Anthropic PHP SDK release numbered below 1.0.0. The engineer needs to know which release meets the goal.

Version 1.0.0 of the Anthropic PHP SDK (`anthropic-ai/sdk`) is the first to use API version `2026-10-21`. The job board's older release doesn't use it.

The link between the two numbers comes from how the SDK handles versions: its requests use the API version that was current when its major version was released, and a project changes API version by upgrading to a new major version. The engineer plans the upgrade to 1.0.0 and follows Anthropic's "Migrating to API version 2026-10-21" guide for the steps.